"Applied balance" is a line that can appear on an invoice for a Claude Pro, Max, or Ultra plan purchased on the web. It shows that a credit already held on the account was used to pay the invoice, either in part or in full. The line should not be read as a new charge, and it is not a discount on that invoice either.